**Q: Before I migrate an extraction pipeline to Claude Fable 5.1: it depends on `tool_choice` type `any` to get valid JSON arguments. Safe to port as is?**

No, that request would fail. Claude Fable 5.1 and Claude Mythos 5.1 launched on September 1, 2026 without support for two `tool_choice` types, `any` and `tool`. Sending either one to these models returns a 400 error. The other two types, `auto` and `none`, were unchanged and still work.

Your real goal is inputs that conform to a schema, and two features guarantee that on these models: strict tool use and structured outputs. Switch `tool_choice` to `auto`, then adopt one of those two features for the schema guarantee before pointing the pipeline at `claude-fable-5-1` or `claude-mythos-5-1`.